**I've been treating everything in `response.content` as answer text. Is that wrong once thinking is involved?**

Yes, because a Claude API response with extended thinking holds more than one kind of content block. Check `block.type` as you iterate. In the Python SDK, a `"thinking"` block carries the reasoning in `block.thinking`, and a `"text"` block carries the answer in `block.text`:

```python
reasoning, answer = [], []
for block in response.content:
    if block.type == "thinking":
        reasoning.append(block.thinking)
    elif block.type == "text":
        answer.append(block.text)
```

One caveat applies on Fable 5/5.1/5.2, Mythos 5/5.1/5.2, Opus 4.7+ and Sonnet 5+: `block.thinking` is empty unless the request sent `thinking={"type": "adaptive", "display": "summarized"}`.